A property manager, Lucian, keeps running into usage limits in Claude Cowork by midafternoon. He starts a separate task for each tenant letter, continues one long conversation across unrelated buildings, and receives formatted documents when he only wanted a yes or no.

Each step Claude takes in Cowork uses tokens, so three changes help:

- **Group related work.** Ask for the tenant letters in one task instead of several.
- **Start a new conversation for unrelated work.** Claude then isn't carrying extra context from earlier topics.
- **Say when a quick answer is enough.** Tell Claude that you don't need a file or finished deliverable.

To track the effect, Lucian can check his usage in **Settings > Usage**.